**How do I work out the number of tokens an image uses on Claude?**

Claude processes an image in patches instead of individual pixels. Each patch is a block of 28×28 pixels and is called a visual token. Divide the width and the height by 28, round each result up, and multiply:

`⌈width / 28⌉ × ⌈height / 28⌉`

A 200x200 px image needs 8 patches each way, so it costs 64 visual tokens. A 1000x1000 px image needs 36 each way, giving 1,296 tokens. If an image exceeds the model's long-edge limit or visual-token limit and is downscaled before processing, apply the formula to the downsized dimensions.